"Sign the person in" is the step of connector sign-up with Claude (beta) that runs when the person returns from Claude's approval page. Your authorization server works in this order:

1. Use your own `state` to find Claude's saved authorization request, and check the callback's `iss`.
2. Exchange the code, then validate the ID token.
3. Search for an account by `sub`, the person's identifier for your OAuth app, and then by email address. A match on address can require a login first.
4. If there's no account, present your privacy policy and your own terms before creating one.